Ahmed, a QA engineer working through the Deal Desk workshop on Claude Managed Agents, wants two things: a side panel that shows whether his session is running, and a way to remove the test sessions he has piled up. Both are handled in `app/api/session/[id]/route.ts`. TODO 4 fetches one session, and the right rail polls that route to show status, agent config, tools and outcome evaluations. With TODO 3 (sending messages) finished, he can watch the session he just messaged flip to `running`. TODO 7 removes a session, and the Delete button, which has a confirm step, calls it.

```ts
client.beta.sessions.retrieve(id)  // TODO 4
client.beta.sessions.delete(id)    // TODO 7
```